**Q: I got a null handler in the callback that fires once Zoom's Smart Summary is running. My guess is that it just means this user isn't allowed to stop it. Am I right?**

Yes. In the Zoom Meeting SDK for Windows, `onSmartSummaryStateStarted` signals that Smart Summary, the AI-generated meeting summary feature, is now active. Its argument is an `IMeetingStopSmartSummaryHandler*`, whose `StopSmartSummary()` method stops the summary. According to the Zoom plugin's example in Anthropic's knowledge-work-plugins repository, that handler is `nullptr` if the current user can't stop it. The example therefore checks the pointer before using it, and leaves the stop call commented out for use when needed.

```cpp
void onSmartSummaryStateStarted(
    IMeetingStopSmartSummaryHandler* handler) override 
{
    if (handler) {
        // Can stop if needed
        // handler->StopSmartSummary();
    }
}
```